Model, system prompt, tools, MCP servers, skills and multiagent roster are stored in a reusable, versioned config called the Agent, with IDs like `agent_…`. The unversioned place where work runs, self-hosted or in Anthropic's cloud sandbox, is the Environment. Conversation history and sandbox state live in a single running instance, the Session, with IDs like `sesn_…`. Communication travels both ways as Events, with `user.*` and `system.*` going out from the client and `agent.*`, `session.*` and `span.*` coming back. Together these are the four core primitives of Claude Managed Agents.